**How do I print just the reply text once Claude's TypeScript tool runner finishes? Is there a string I can log straight away?**

Awaiting the runner gives you the final message, and the text sits in its content blocks. With the beta tool runner in Anthropic's TypeScript SDK, loop over `finalMessage.content` and read `block.text` from blocks whose `type` is `"text"`:

```typescript
const finalMessage = await client.beta.messages.toolRunner({
  model: "claude-opus-5-6",
  max_tokens: 1024,
  tools: [getWeatherTool],
  messages: [{ role: "user", content: "What's the weather like in Paris?" }]
});

for (const block of finalMessage.content) {
  if (block.type === "text") {
    console.log(block.text);
  }
}
```

Here `client` is `new Anthropic()`, and `getWeatherTool` stands for a tool you defined with `betaZodTool()` or `betaTool()`. The runner executes that tool whenever Claude calls it, before the promise resolves.